**Decision guide: where to put four Claude Code authentication settings**

Claude Code has user (`~/.claude/settings.json`), project (`.claude/settings.json`), local (`.claude/settings.local.json`) and managed settings, the last being what an organization deploys. The goal determines the location.

**You want only listed organizations to log in.** Put `forceLoginOrgUUID` in a managed source, where claude.ai account logins must then belong to an Anthropic organization you list. Other settings files accept the key too, but Claude Code performs no organization check from them, and a single UUID there pre-selects the organization at login.

**You want to supply the cloud gateway address for `/login`.** Put `forceLoginGatewayUrl` in a managed source on the machine: `managed-settings.json`, the macOS plist, the Windows HKLM registry, or a policy helper. User settings work under two conditions together: the machine has none of those sources, and Claude Code is v2.1.295 or later.

**Your gateway sits in a public IPv4 block that your internal network uses.** Put `gatewayInternalNetworks` (v2.1.268 or later) in one of the same four on-machine sources. It is managed-only, so it has no user-settings fallback.

For both gateway keys, the per-user HKCU registry and server-managed settings are the wrong place, since Claude Code ignores the keys there.

**You want Google Cloud credentials refreshed for you.** `gcpAuthRefresh` can go in any settings file. It is a string holding a shell command that Claude Code runs when Application Default Credentials for a Google Cloud provider, such as Google Cloud's Agent Platform, have expired or can't be loaded:

```json
{
  "gcpAuthRefresh": "gcloud auth application-default login"
}
```

Leave it unset, the default, if you prefer to refresh the credentials yourself.